**Recognizing a Claude Tag domain entry from its ID**

An ID beginning with `apr_` in a Claude Tag API response belongs to a domain entry, a Bundle's allow or block entry. To find which Bundle owns it, read `bundle_id`. For its history, `created_at` gives the time it was added and `updated_at` the latest change, both in RFC 3339 format. A read-only entry shows `true` in `read_only`. The `match` and `action` objects come back too, and `type` always reads `bundle_domain`. The Claude Tag API is in beta and limited to Claude Enterprise organizations.